To tell the proxy of a Claude Enterprise MCP tunnel stack where an MCP server is, pair a route name with an address written as `scheme://host:port`, leaving off any path. Those pairs form the `routes` map, which `mcp-proxy` requires and for which no default exists. Logging needs no setup, since the proxy logs at `info` when nothing is set. Choosing `debug`, `warn`, or `error` instead is done through the `log_level` field.